Marta builds an internal assistant for a publishing team with the Claude Agent SDK. During a session, Claude asks for approval to rewrite a batch of chapter files, and the editor realizes that the whole task is wrong: she wants a style report and no rewrites at all. Marta's approval handler, the `canUseTool` callback (`can_use_tool` in Python) that receives Claude's tool requests, can only allow the call or deny it with a message.

A denial with guidance suits a nudge, because Claude reads the message and decides how to proceed based on that feedback. For a complete change of direction, the Agent SDK offers streaming input. Marta's application uses streaming input to send Claude the editor's new instruction directly. This bypasses the current tool request and gives Claude entirely new instructions to follow, so the editor's request for a style report arrives as an instruction of its own.